Dmitri leads a team whose CI runs take too long and whose pull requests outnumber what reviewers can read. He wants help from Claude without giving up human sign-off. The Walk level of the Deploy stage in Anthropic's article "The path to an AI-native SDLC" fits that aim, since Walk is the maturity level where people approve.

At this level Claude helps diagnose CI failures and reviews every PR using the team's REVIEW.md. Engineers run a slash command like `/ship` to open a PR and have Claude work on review comments and failed checks. Two human controls remain in place. A code owner approves every PR, and a hook blocks Claude's Bash deploy commands until a release manager approves. On Dmitri's team, then, both the PR approval and the release approval would still belong to people.